An engineer approving a batch of CAD variants is meant to see the whole plan up front: which parameters vary and over what ranges, how values are picked and why, and how many variants result. Values can be picked by a fixed step, from a set of named values, or by a sampling method. The total has to appear as an explicit number, not be left implied by the ranges. Claude presents this plan before anything runs, as required by the design-space-explore skill in Anthropic's Claude for Manufacturing plugin.